**Why a local session can return 404**

A 404 for a local session ID in the Claude Compliance API can mean that all of the session's inference calls have aged out. The check happens when the response is served, so an ID that worked earlier can stop resolving after the session's last call passes out of retention. This serve-time retention enforcement is the behavior of the retrieve local session endpoint, `GET /v1/compliance/apps/sessions/local/{local_session_id}`.